# Decision guide: Opus or Fable for fast mode in Claude Code

Fast mode is the Claude Code configuration that trades a higher per-token cost for faster responses. This guide applies to the Anthropic API.

**Which models qualify?** Claude Fable 5.2, Claude Opus 5.5, and Claude Opus 5 support it, with Opus 5 in research preview. It isn't generally available for Opus 5.6. On a subscription plan, plan for usage credits, since fast mode bills to those only.

**You want a settings file to be enough.** Choose Opus 5.5 or Opus 5. Putting `"fastMode": true` in your user settings file turns fast mode on for a model that supports it. Fable 5.2 is the exception, because that line has no effect there until you run `/fast` while using Fable 5.2.

**You want fast mode on Fable 5.2.** Select the model first, then run `/fast`. Enabling fast mode on Opus 5.5 and then switching to Fable 5.2 turns it off, unless it was turned on while using Fable 5.2.

**You want it to stay on tomorrow.** By default, fast mode enabled in an interactive session persists across sessions on a supported model. For Fable 5.2, persistence depends on having enabled it while on Fable 5.2. That choice then lasts until one of two things happens:

* you turn fast mode off, or
* you turn fast mode on with another model.

**You want a clean start every time.** Configure per-session opt-in, which makes fast mode reset each session. With it set, the Fable 5.2 choice does not carry across sessions either.